Hana runs platform tooling for a game studio. She installs a build plugin in Claude Code, the install raises no error, yet the plugin stays disabled. Running `claude plugin list` shows:

```
Requires "secrets-vault@your-marketplace" ~2.1.0, installed 3.0.0
```

The build plugin depends on another plugin, `secrets-vault`, with the version constraint `~2.1.0`. The studio's marketplace references `secrets-vault` by a relative path such as `./plugins/secrets-vault`. When no git tag satisfies the constraint for a relative-path dependency, Claude Code installs the marketplace's current copy and checks the constraint when the plugin loads. Here that copy is 3.0.0, outside the range, so the dependent plugin stays disabled.

For relative-path plugins, tags live on the marketplace repository and the marketplace maintainer creates them, in the form `secrets-vault--v2.1.0`. A dependency with its own repository behaves differently: without a matching tag, the install fails.